A company selling an automated bug-fixing service runs Claude Opus 5.5 at `high` effort. It wonders whether letting the agent ask a second model for guidance on hard tickets would be worth the money.

Anthropic measured this setup, the advisor strategy, which uses the beta advisor tool. On an internal agentic-coding benchmark, Claude Opus 5.5 at `high` ran the loop and consulted a Claude Fable 5.1 advisor about 1.4 times per attempt. The pairing scored 90.1%, which is 1.7 points over Opus 5.5 alone at the same effort and at the edge of run-to-run noise. It cost $2.92 USD per attempt, about 2.1 times the executor alone.

That point lands about on Claude Opus 5.5's own effort curve, so the advisor bought roughly what more effort does. The company should sweep effort on its own tickets and adopt the pairing only if it beats that curve.